Marisol runs a two-person agency that builds websites for local restaurants. She has started asking Claude to draft pages, but the results look alike from client to client, and she wants a written guide she can share with her partner. Anthropic published one on claude.com on November 12, 2025: the article "Improving frontend design through Skills." It gives best practices for building richer, more customized frontend design with Claude and Skills, which are documents of instructions that Claude loads on demand. The article is filed under the Claude apps product and lists a 13-minute reading time. Marisol will find in it an explanation of why unguided output turns generic, example prompts for typography and themes, and a general-purpose prompt of about 400 tokens that can be loaded as a skill.